# Decision Guide: Four View-Only Admin Scopes in Zoom Classic OAuth

A Zoom classic OAuth scope is a named permission with a list of associated APIs. This guide covers four scopes that end in `:read:admin`, as listed in the scope reference bundled with the oauth skill of the Zoom plugin for Claude (anthropics/knowledge-work-plugins). Start from the data that the app has to read.

**Does the app report on team chat?** Look at `report_chat:read:admin`, whose description is "View your team chat history report". It has a pair of APIs, Get chat message reports and Get chat sessions reports.

**Does the app read ZVA data?** The match is `zva_report:read:admin`, described as "View zva engagements". Five APIs belong to it: Get ZVA transcripts, Get ZVA variable details, Get ZVA query details, Get ZVA Surveys and Get ZVA engagements.

**Does the app show which roles exist and who holds them?** The scope `role:read:admin` is associated with List roles, List members in a role and Get role information. Those three read APIs are its whole list, so an app that has to create or assign roles will not find those operations here.

**Does the app display Zoom Rooms information?** Use the entry for `room:read:admin`, described as "View all users' Zoom Rooms information". Every API associated with it is a Get or a List operation. Together they reach Zoom Rooms and their profiles, settings, locations, devices and device profiles, along with Digital Signage content and playlists and the Zoom Rooms virtual controller URL.

An app that answers yes to more than one question has APIs spread over more than one of these scopes.